Two bootcamp students, one on a Mac and one on Windows, want to try an agent that remembers things between conversations. They pick the Python notebook "Memory & context management with Claude Sonnet 4.6" from the Claude Cookbook, published May 22, 2025, which demonstrates the memory tool and context editing.

They create a virtual environment, activate it and install the dependencies. Only the activation line differs:

```
python -m venv .venv
source .venv/bin/activate   # macOS/Linux
# or: .venv\Scripts\activate   # Windows
pip install -r requirements.txt
```

In VSCode, they select `.venv` as the kernel at the top right. Next they copy the example environment file:

```
cp .env.example .env
```

Each student then gets an API key from https://console.anthropic.com/ and adds it to the `.env` file as `ANTHROPIC_API_KEY`.